`remoteFileDownloads`, while unset, follows the signs of an administrator that Claude Desktop finds on the device, and the timing differs by direction. When a profile, a policy, or Claude Code's managed settings appear, an open app goes from `all` (any size) to `limited` (certain types, with size caps) at the next download. After every sign of an administrator is removed from the device, the app keeps `limited` until its next launch.